Paying to test whether a Claude API application can run faster is one decision, and agreeing that every task may cost more afterward is another. Approval of the first does not carry over to the second. A lever that raises the bill is therefore proposed with its price and left unwritten until the user picks an allowance that covers it. Absent such an allowance or a statement that speed is wanted at any price, the default is no added cost. That allowance is the per-task cost limit used by `/claude-api latency-optimize`.